**Porting an existing agent: what has to go**

Imagine an agent whose loop is run by an SDK helper, whose requests are sometimes submitted as a batch, and whose history is summarized when the code asks for it. Moving that agent to async tools on the Claude Messages API means giving up all three habits. The loop becomes hand-written code that sends Messages API requests itself. The features left behind are the tool runner (SDK), batch processing and compaction on demand, none of which is available with async tools.